**Dropping an in-use encryption key from a Terraform configuration**

You may want an encryption key out of your Anthropic Terraform configuration even though a workspace still uses it. Deletion isn't available in that state: the provider deletes a key configuration on `terraform destroy` only when zero workspaces use it, active or archived, and attachment can't be undone. The way out is to stop managing the key. Write a Terraform `removed` block with `lifecycle { destroy = false }` inside it for the `anthropic_external_key` resource.